**`elevenlabs_client.text_to_speech.stream` for one sentence**

`elevenlabs_client.text_to_speech.stream` is the Python call that the Claude Cookbook's ElevenLabs voice assistant notebook makes for each complete sentence of the reply streamed from `claude-haiku-5-5`. It receives the selected voice ID (`VOICE_ID`), the output format `mp3_44100_128`, the sentence text and the TTS model `eleven_turbo_v2_5`, and its result is iterated to get audio chunks. The notebook labels `mp3_44100_128` as the free tier format.

```python
audio_gen = elevenlabs_client.text_to_speech.stream(
    voice_id=VOICE_ID,
    output_format="mp3_44100_128",  # Free tier format
    text=complete_sentence,
    model_id="eleven_turbo_v2_5",
)
```